An infusion was stopped partway through, and the patient later developed a rash. A drug safety associate must decide whether someone who got only part of one dose belongs in the side-effect tables.

In Anthropic's clinical-trial-protocol skill (anthropics/life-sciences), the answer is yes. The Safety population is all participants who received at least one dose, or a partial dose, of study intervention. It is analyzed as-treated, meaning according to the treatment actually received, and it excludes people who were randomized but never dosed. The skill makes it the primary population for all safety analyses.

A separate, optional group is the Evaluable population, used if applicable. It holds participants with valid baseline and post-baseline measurements for a specific endpoint, and it serves sensitivity analysis for that endpoint. The patient with the rash enters the Safety population, and joins an Evaluable population only with those valid measurements.